**Design note: a Rust service around Claude Managed Agents**

Our service receives information from Claude Managed Agents (beta, under `client.beta()` in the Rust SDK) by two routes: it reads a session's server-sent event (SSE) stream, and it accepts webhook deliveries. These are the decisions for each.

**Configuration.** The client is built with `Client::from_env()`. That constructor picks up the webhook verification secret from `ANTHROPIC_WEBHOOK_SIGNING_KEY`, so deployment has to set this variable wherever the webhook handler runs.

**The reader task.** One loop owns the session's stream. Some of our custom tools are slow, and a person approving a tool call can be slower. Both kinds of work are handed to `tokio::spawn` (or `spawn_blocking` where the code blocks), which leaves the loop free to go on reading the stream in the meantime.

**Handled IDs.** The reader records the ID of every event it processes. This record exists for recovery after a dropped stream.

**Recovery.** With `events` bound to `client.beta().sessions().events()`, a lossless reconnect goes as follows. The service first calls `events.stream(&session.id)` to get a new stream. It then goes through `events.list(&session.id).auto_pager()`, which reads the session's event history, and ignores any event whose ID is already on record.

The history read is required. A freshly opened stream carries later events only, so anything emitted while we were disconnected is absent from it. Listing fills that gap, and the ID record stops the overlap with earlier work from being handled twice.